Console Admin API keys are not the only keys on Claude Platform that can see Safety Cases and Safety Notices. If an organization has a parent organization, and the beta Safety Cases API is available, those records can also be read by keys carrying the `read:org_audit` scope. Such a key is limited to the cases and notices of the organization it belongs to. Without a parent organization, the scope does not permit this reading.